**Q: Half our team uses Claude Desktop with Claude Platform on AWS, and the other half with Claude Models on Google Cloud (Anthropic managed). We have lots of MCP tools. Do I have to enable anything so their schemas don't all land in the context window?**

No. The feature you want is MCP tool search, which loads MCP tool schemas on demand instead of inlining every one into the context window. In Claude Desktop on 3P (third-party deployments), it is on by default on both Claude Platform on AWS and Claude Models on Google Cloud (Anthropic managed).

With tool search on, sessions send experimental request headers and fields to the provider. Not every deployment shares this default: Microsoft Foundry, for example, has tool search off until `toolSearchEnabled` is set to `true`.